**I'm recording a tutorial video with Claude Code and my email address shows in the header. Do I have to blur it in editing?**

There's a simpler route: demo mode. Start Claude Code with the environment variable `IS_DEMO` set to `1`.

```bash
export IS_DEMO=1
claude
```

In demo mode, your email and your organization name are hidden in two places, the header and the output of the `/status` command. Onboarding is skipped as well. The mode is useful for recording a session like yours and for streaming one live. Since a variable set in the shell lasts for that terminal session only, a new terminal without the export starts Claude Code normally.